**Decision guide: put the budget on the session or on the deployment?**

Claude Managed Agents (beta, `anthropic-beta: managed-agents-2026-04-01`) accepts a `budget` in two places: on a session, which is one run of an agent, and on a deployment, which fires sessions on a schedule. The shape is shared:

```json
{
  "budget": {
    "type": "limit",
    "max_list_cost": { "amount": "500", "currency": "USD" }
  }
}
```

The `amount` is in cents and written as an integer string, so this example is $5, not $500. No currency other than `USD` is accepted. For a session, the figure is a hard limit on list-priced spend.

**You create the session yourself.** Decide on the cap before calling CreateSession. The session update call lets you alter the number or take the budget away afterward, but there is no way to give a budget to a session once it exists without one.

**A schedule creates the sessions.** Put the budget on the deployment. CreateDeployment handles optional session configuration, including `resources`, `vault_ids` and `budget`, just as CreateSession does. Every session that the deployment fires receives its own copy of the budget, which makes the amount a cap per fired session.

The two also differ in how forgiving they are:

| Action | Session budget | Deployment budget |
| --- | --- | --- |
| Set at creation | Yes | Yes |
| Add later where none exists | No | Yes |
| Add back after clearing | No | Yes |

If you launched a scheduled job uncapped, you can add a budget to the deployment afterward. If you launched a one-off session uncapped, that session cannot gain one.